**The captured call as the condition for listing**

A captured call, meaning a Claude API inference call recorded for a session, is what puts a Claude Enterprise session on a user's machine into the Compliance API's local session list. At least one is required. A session that ended before capture started for the organization has none and is absent. For a session already running at that point, `created_at` is the time of its first captured call. A listed session can still have messages marked as unavailable, for example when Anthropic's data-handling policies withhold their content.